"Does someone have to check every single AI draft?" a quality assurance director is asked by teams in several countries. Anthropic's Enterprise AI Transformation Guide for Life Sciences handles this through quality standards, one of four key components of its AI governance framework. Quality standards set review requirements and accuracy thresholds, and they define when outputs need human verification and when they can proceed. The director answers by writing down which outputs require a person's check and what accuracy must be met. The multi-country part falls under another component, compliance protocols, which meet regulatory requirements across jurisdictions, from GDPR to FDA regulations and GxP (Good Practice) standards. The guide's rationale is that a good framework enables innovation while managing risk through policies that balance protection with productivity. Its other two components are access controls and usage guidelines.